**Q: We're rolling out Claude Code on Google Cloud. Do we need to get every cost setting right on day one, or is it normal to adjust them later?**

Adjusting later is the intended approach. The claude.com article "Manage costs and demonstrate ROI for Claude Code on Google Cloud" (October 27, 2026) organizes cost management into three levers. Control means setting guardrails that guide usage, track means getting granular oversight of where spend happens, and prove means identifying the value that the spend produces. The article describes control → track → prove as a continuous loop. You begin with reasonable defaults, and as usage data comes in you refine those defaults by role and by team. The first configuration is a starting position that real usage then informs.